**Q: My Zoom Windows Meeting SDK Custom UI container fires `onLayoutNotification`. What am I supposed to do in it?**

Recalculate and re-apply every video element's position. The partner-built Zoom plugin in anthropics/knowledge-work-plugins advises this whenever the video container receives `onLayoutNotification(RECT wnd_client_rect)`. Its example gives the active speaker the top 70% and splits the bottom 30% evenly and horizontally among the gallery elements:

```cpp
void OnLayoutNotification(RECT clientRect) {
    int width = clientRect.right - clientRect.left;
    int height = clientRect.bottom - clientRect.top;

    // Active speaker: top 70%
    RECT activeRect = { 0, 0, width, (int)(height * 0.7) };
    pActiveElement->SetPos(activeRect);

    // Gallery: bottom 30%, evenly split horizontally
    int galleryTop = (int)(height * 0.7);
    int elemWidth = width / galleryCount;
    for (int i = 0; i < galleryCount; i++) {
        RECT r = { i * elemWidth, galleryTop, (i+1) * elemWidth, height };
        normalElements[i]->SetPos(r);
    }
}
```

Each element gets a fresh `SetPos` call computed from the client rectangle that was passed in.